**Q: I want to script changes to my MCP Inspector server catalog, but half those servers are offline right now. Will the CLI try to reach them and fail?**

It won't connect at all. The MCP Inspector CLI's `servers/*` methods read or write the catalog, the file of named Model Context Protocol servers, without connecting to anything.

- `servers/list` reads the catalog and needs no companion flags.
- `servers/show` reads one entry and requires `--server`.
- `servers/add` writes an entry and requires `--server` plus a positional target or `--server-url`.
- `servers/edit` requires `--server` plus what to change.
- `servers/remove` requires `--server`.

```bash
mcp-inspector --cli --method servers/list
mcp-inspector --cli --method servers/show --server myserver
mcp-inspector --cli --method servers/remove --server myserver
```